**Stop at the second or third nudge**

Two or three unanswered requests for a progress update are the most an application should send during one quiet turn of a Claude agent. These reminders, beta turn-scoped system messages that hold until the next user message, are placed after the tool results in the conversation. Sending them over and over carries a risk: frequent text in that spot can be taken for a prompt injection by Claude Sonnet 5.5. Anthropic's Python example enforces the cap with this constant:

```python
MAX_REMINDERS = 3
```